A customer success manager at a payroll software firm got an email asking for someone's personal data, but he can't yet confirm who sent it. He assumes the countdown begins once the sender proves their identity.

That assumption conflicts with the "clock-start rule" in the dsar-response skill of Anthropic's claude-for-legal privacy-legal plugin. For a Data Subject Access Request (DSAR), the response clock starts on receipt of the request, not on completion of identity verification, unless the applicable regime says otherwise. The skill says not to tacitly toll (quietly pause) the clock while verification is pending. If a regime has a different trigger, it must be cited, not assumed.

The skill's acknowledgment template reflects the rule. After asking for a specific verification step, it tells the requester: "This does not pause our deadline; we continue to work in parallel."